A tutoring app automatically sends "please continue" whenever its Claude Managed Agents session stops. For some students the nudge now comes back with a 400 error, and resending it changes nothing.

Those sessions have probably paused at their session budget. The `session.status_idled` webhook fires both when the agent awaits input and when the budget pauses it, so the handler has to tell the two apart. List the session's events and read `stop_reason` on the latest `session.status_idle` event. When it is `budget_reached`, further `user.message` events return a 400. Only changing the budget or removing it resumes the session.

The app should therefore check the stop reason before nudging. On `budget_reached`, it skips the message and decides whether to change or remove the budget. A budget's amount is in cents, so "500" is $5.